While a tool that Claude Opus 5.6 requested is still running, an agent harness may notice something worth passing on as an operator instruction. Writing it into `messages` at that moment would put it after the `assistant` turn's `tool_use` block but ahead of the reply, and the Claude Messages API returns a 400 error for that order. The harness should hold the text, add the `user` message containing the `tool_result` blocks, and only then append the `role: "system"` entry. That slot, just before Claude's next turn, is the valid one for a content-carrying mid-conversation system message.